**Where a memory store lives inside a Claude Managed Agents session**

A memory store is a named container of text files that a Claude Managed Agent can keep across sessions. Memory stores belong to the Claude Managed Agents public beta, so the API may change before general availability. When a store is attached to a session, it is mounted in the agent's environment, the container where the agent runs, and Claude works with it through its standard file tools.

The location does not have to be guessed. The session object that `client.beta.sessions.create(...)` returns in the Python SDK has a `resources` list, and each entry of type `memory_store` carries a `mount_path`:

```python
session_one = client.beta.sessions.create(
    agent={"type": "agent", "id": agent.id, "version": agent.version},
    environment_id=environment.id,
    resources=[memory_resource],
)
for resource in session_one.resources:
    if resource.type == "memory_store":
        print(f"Mounted at {resource.mount_path}")
```

Here `memory_resource` is a dictionary with `"type": "memory_store"`, the store's ID in `memory_store_id`, `"access": "read_write"` and an `instructions` string. In the Claude Cookbook shopping-assistant example published April 24, 2026, the store was named "Shopper Preferences" and the loop printed `Mounted at /mnt/memory/shopper-preferences`.

That path names a directory that holds files; it is not itself a file. The same example, whose code defaults to the model `claude-sonnet-4-6`, shows this in practice. On the customer's first visit the store was empty. The agent checked it with its bash tool and found nothing. It then used its write tool to record the size, budget, material and color preferences the customer had just given, and those notes ended up one level down, in `/mnt/memory/shopper-preferences/preferences.md`. On a later visit the agent ran `ls /mnt/memory/shopper-preferences/` to see which files the directory contained.